Getting a list of records, a constraint or an earlier finding from a coordinator to a worker takes a deliberate step in the Claude Managed Agents beta, since each agent's thread keeps its conversation history to itself. The coordinator can save the material as a file, because every thread in the multiagent session uses the same container and filesystem. Its other option is to spell the material out in the delegated message that assigns the task.